`IBatchRequestContactHelper` and `IBatchCreateBOHelper` are the deepest interfaces in the Zoom Windows Meeting SDK's tree of singletons. The Zoom plugin's singleton hierarchy guide, in Anthropic's knowledge-work-plugins repository, places both at Level 4 and labels each `[LEAF - MAX DEPTH]`; no other interface in the tree carries that label. They sit on different branches:

```
IAuthService → INotificationServiceHelper → IPresenceHelper → IBatchRequestContactHelper
IMeetingService → IMeetingBOController → IBOCreator → IBatchCreateBOHelper
```